**`claude --resume <session>` from the shell on a running background session**

From Claude Code v2.1.285, `claude --resume <session>` aimed at a background session that is still running runs `claude attach` on it in the same terminal and does not load the transcript. A prompt on the command line goes to the session as its next turn first, and Claude Code prints `Sent your prompt to the background session (<id>); opening it…` before attaching.

```bash
claude --resume <session> "check the tests too"
```

Typing `claude -p --resume <session> "prompt"` at a terminal has the same effect, so `-p` doesn't keep that run non-interactive.